**Q: Which has more places to go with its reasoning intact, a chat begun on Claude Opus 5.5 or one begun on Claude Sonnet 5.6?**

The Opus chat, by a wide margin. Thinking blocks carry a model's reasoning from earlier turns, and those from Claude Opus 5.5 or Claude Opus 5 are read by Claude Sonnet 5.6, Opus 5.6, Fable 5.2, Mythos 5.2, Fable 5.1, and Mythos 5.1. They are not read by Claude Sonnet 5.5 or Claude Haiku 5.5, so a switch to either one drops the reasoning.

Blocks from Claude Sonnet 5.6 have a single destination besides Sonnet 5.6 itself: Claude Opus 5.6. Note the asymmetry between your two candidates. Opus 5.5 to Sonnet 5.6 keeps the reasoning, and Sonnet 5.6 to Opus 5.5 drops it, without an error.